**Q: I got a new Slack token and want to swap it into my Managed Agents vault. I copied my Java create call, so `vault.id()` goes first in `update(...)` too, right?**

No, the IDs are arranged differently. When you rotate a credential in a vault (the beta Claude Managed Agents store for MCP credentials), for example after a token refresh, the Anthropic Java SDK's `update` takes the credential ID as its positional argument. The vault ID moves into the `CredentialUpdateParams` builder through `.vaultId(...)`. It is `create` that takes the vault ID positionally.

```java
client.beta().vaults().credentials().update(credential.id(),
    CredentialUpdateParams.builder()
        .vaultId(vault.id())
        .auth(BetaManagedAgentsMcpOAuthUpdateParams.builder()
            .accessToken("xoxp-new-...")
            .expiresAt(OffsetDateTime.parse("2026-05-15T00:00:00Z"))
            .refresh(BetaManagedAgentsMcpOAuthRefreshUpdateParams.builder()
                .refreshToken("xoxe-1-new-...")
                .build())
            .build())
        .build());
```

Keep both IDs on hand, since rotation uses the two together.